Adding tool use to a streaming Python call changes only the arguments. A plain streamed Claude request passes `model`, `max_tokens` and `messages`; a weather assistant passes two more, a list of tool definitions and a tool choice, and keeps the same loop over `stream.text_stream`.

```python
client = anthropic.Anthropic()

with client.messages.stream(
    model="claude-opus-5",
    max_tokens=1024,
    tools=[{
        "name": "get_weather",
        "description": "Get the current weather in a given location",
        "input_schema": {
            "type": "object",
            "properties": {"location": {"type": "string", "description": "The city and state, e.g. San Francisco, CA"}},
            "required": ["location"],
        },
    }],
    tool_choice={"type": "any"},
    messages=[{"role": "user", "content": "What is the weather like in San Francisco?"}],
) as stream:
    for text in stream.text_stream:
        print(text, end="", flush=True)
```

Those extra arguments, `tools` and `tool_choice`, go directly to the Anthropic Python SDK's `client.messages.stream()`.